**What Vim mode in Claude Code supports**

Vim mode is Claude Code's Vim-style editing mode for the prompt input. It supports a subset of the motions and operators from Vim's NORMAL and VISUAL modes, not the whole set. Supported examples include `hjkl` navigation, selection with `v` and `V`, and the operators `d`, `c` and `y` used with text objects.